The `enabled` setting must be written out as `false` if a Terraform-managed Claude Tag channel or workspace should keep Claude off (beta API, Claude Enterprise organizations only).

```hcl
settings = {
  enabled = false
  # also declare the other settings you want to keep
}
```

Omitting it clears a stored `false`. Claude then turns on unless the inherited value is `false`, because Claude is on when no settings level sets `enabled`.